**How to write result rows for an eval hill-climbing run**

In the `/claude-api hillclimb` workflow, an eval runner scores a Claude-powered app every round and stores the outcome in `results.jsonl`. A "rep" is one repeated run of a case.

1. **Append one JSON line per case per rep, as soon as that case completes.** If the process crashes partway through, the finished cases are already on disk.
2. **Identify the case.** Use `prompt_id`; the spellings `id` and `case_id` are accepted too. Add `rep`.
3. **Store the whole prompt** in `prompt`, since the report displays it.
4. **Order the tags.** The first one, `tags[0]`, is the primary grouping key.
5. **Record the grade.** It can be a bool, a number, or a dict from metric id to number. For metrics of the judge kind, you can add `explanation`, a sibling dict from metric id to the judge's reasoning.
6. **Spell performance keys exactly.** Unlike the case id, they have no aliases.

```json
{ "prompt_id": "case_17", "rep": 0, "prompt": "...full prompt text...",
  "tags": ["topic-a", "hard"],
  "grade": {"pass": 1, "quality": 7.2, "verbosity": 3.0},
  "explanation": {"quality": "Cites two sources; balanced."},
  "model": "claude-opus-5-6",
  "latency_s": 12.4,
  "tool_calls": 2, "web_searches": 1,
  "usage": {"input_tokens": 1200, "output_tokens": 480} }
```

Two further keys are optional. `attachments` takes a list of `{kind: "image"|"file"|"url", ref, alt?}` objects, which the report shows alongside the prompt. `meta` takes any dict, and its contents surface in the transcript header.